Kofi keeps improving a project-status plugin that he gave to six project managers. After each edit he has been messaging them a fresh zip. Last week one manager also complained that the plugin had stopped working right after Kofi added a hook.

If Kofi distributes the plugin with **Share** on a Claude Team or Enterprise plan, the zips aren't needed. People who have the shared plugin turned on get his new version wherever they use Claude, including chat on the web.

The complaint has an explanation too. A new version of a shared plugin can turn it off for recipients, and adding a hook is one example of a change that does so. The manager can open the plugin and turn it back on. Because a hook runs on the person's computer, Claude asks for confirmation first.